**Does the 30-day retention rule cover all the newest Claude models? I assumed that Sonnet 5.6 and Haiku 5.5 were included.**

They aren't. Across Claude Opus 5.6, Fable 5.2, Sonnet 5.6, Haiku 5.5, Opus 5.5, Sonnet 5.5 and Haiku 4.5, the 30-day data retention requirement applies to just two models: Claude Opus 5.6 and Claude Fable 5.2. Even there an exception exists, since some organizations qualify to use those two with zero data retention (ZDR) instead.

Anyone who has a ZDR arrangement or uses a cloud platform should check the model-specific data retention requirements before sending requests. When a configuration doesn't meet them, the Claude API responds with a 400 error.